Somewhere in a karaoke app's codebase sits a helper that swaps a hyphen for `@` in model names, written when lyric prompts went through Google's Agent Platform. The app is moving to the Google Cloud option that Anthropic operates, and a developer asks whether the helper comes along.

It should be dropped. Claude Models on Google Cloud (Anthropic managed) uses Claude API model IDs unchanged. That holds for Claude 4.6 and later models and also for models earlier than Claude 4.6. An earlier model is therefore written with its hyphen, in the request body:

```json
{ "model": "claude-haiku-4-5-20251001" }
```

The form `claude-haiku-4-5@20251001` belongs to Claude Models on Google Cloud (Google managed), which uses `@` before the snapshot date for models earlier than Claude 4.6. Any stored values in that form go back to their Claude API spelling during the move.